Novelists load an entire manuscript into an editing assistant and then talk about it all afternoon. Typo checks need little thought, while a question about a plot hole needs a lot. The developer's workaround is two separate conversations, one quick and one deep, each holding its own copy of the book.

A single conversation can do both. Effort, the `output_config.effort` setting that decides how many tokens Claude spends, can be changed mid-conversation by placing an `output_config` on an individual message. This per-message change preserves the prompt cache.

Claude Fable 5.1 and Claude Opus 5.5 support it, and Claude Opus 5 supports it on supported platforms. On Claude Opus 5, a per-message effort change combined with `thinking: {"type": "disabled"}` returns a 400 error, so requests there should omit `thinking` or send `thinking: {"type": "adaptive"}`.